An agency that builds chatbots for small bakeries, florists and salons opens a Claude Console workspace per client and wants each new client's Claude traces forwarded automatically, apart from an internal sandbox. When adding a telemetry destination, the endpoint that receives the Claude API's OpenTelemetry spans, you pick a **Workspaces** option. **All** covers every workspace in the organization, including the Default Workspace and any created later. **All except** behaves like **All** but leaves out the workspaces you pick. **Selected** covers only the ones you pick. The agency should choose **All except** and select the sandbox in the search box under the options; future client workspaces are then included. Spans go to every enabled destination covering the workspace where the request or session runs, so overlapping destinations each receive them.